Turning search hits into prompt-ready text is a separate step in the Claude Cookbook's RAG (retrieval augmented generation) guide from July 2, 2024. Every hit becomes one block between `<document>` and `</document>`, starting with the chunk heading, followed by the original content under the label "Text" and the summary after "Summary:". The blocks are appended into one string. The hits themselves come from `db.search(query, k=3)`, and the caller receives them alongside the string through `return results, context`. The Python function responsible at Level 2 is `retrieve_level_two(query, db)`.